**Rate limits for Claude Code cloud sessions**

A Claude Code cloud session is a Claude Code session that runs on cloud infrastructure. Cloud sessions do not come with their own rate limit allowance. They share rate limits with all other Claude and Claude Code usage within your account, so work done in the cloud and work done elsewhere with Claude draw on the same limits. The cloud VM itself carries no separate charge. Cloud sessions are available on Pro, Max, Ultra, and Team plans, and for Enterprise users with a seat that includes Claude Code.